**Q: If I pass a tool-change time into Fusion's `getMachiningTime`, the cycle time it gives back already includes tool changes, right?**

No. According to the CAD adapter reference in the Claude for Manufacturing plugin, `getMachiningTime` returns cycle time per operation but ignores the tool-change time it is given. The reference's instruction is to "add tool changes yourself." This applies to the CAM path of the plugin's `quote-build` skill, which gets setups, operations, toolpaths and machining time from the model that `rfq-to-quote` built and the estimator confirmed. Take the per-operation cycle times from Fusion and then add the time for tool changes as a separate step, because the returned figure leaves it out.